# Exercise with answers: which thinking blocks must go?

A stored Claude API conversation has six assistant turns, each containing `thinking` or `redacted_thinking` blocks. These blocks can repeat earlier text, and a developer cannot read or edit what is inside them. Decide the cleanup for each case.

**(a) A secret key was pasted in the user message before turn 3.**
Remove the key from that message and from any other message or summary that holds it. Delete the thinking blocks of turns 3 through 6, which come after its first appearance. Those of turns 1 and 2 precede it and can stay.

**(b) The key was in a definition inside `tools`.**
Remove it there and wherever else it occurs, then delete the thinking blocks of all six turns. The same holds for text in `system`.

**(c) The key also appears in a compaction block summarizing older turns.**
Delete that block and start from your own summary, in addition to deleting the thinking.

**(d) A `tool_result` after turn 4 contained injected instructions.**
Keep the block, since its `tool_use` requires one, and swap its content for a short note. Delete the thinking of turns 5 and 6. Inspect the tool calls from those turns and reverse what needs reversing.

**(e) A colleague proposes `prefix_mismatch_behavior: "drop_block"` in place of deletion.**
That is insufficient. The setting keeps requests from failing, yet the blocks stay in the stored history.

**(f) Another colleague wants the removal reverted to recover the thinking.**
Decline, because safety and privacy come first. If the harness turns out to redact sent turns routinely, change it to redact before a turn is first sent.